**Telling a refused start from an error in a live run**

When the server reports a workflow problem in the Claude Managed Agents beta, check `workflow_run_id` first. If it is `null`, no run (execution of the agent's multi-agent program) was created, and there is nothing to track. If it has a value, the run remains open until `workflow_run.status_ended`, and a run that ends in error repeats the same error there. Both situations use one event, whose `error` holds a `type` and a loggable `message`: `workflow_run.error`.